A graduate student has 600 interview transcripts to condense with Claude and has only ever written code that asks one question and reads one answer. He can let the job run overnight and wants to know what the program's overall shape should be.

A Message Batch on the Claude API fits, because it sends many requests together at 50% less per request, with replies arriving within 24 hours. The program has three steps:

1. Send all the requests in one call. In the Python SDK, that call is `client.messages.batches.create()`.
2. Get the results once Claude finishes. `client.messages.batches.retrieve()` reports the status, and `client.messages.batches.results()` fetches the results.
3. Check which requests succeeded or failed, and send the failed ones again in a new batch.

The third step matters because the batch returns a result for every request, including those that failed.